**We're on Infor M3. How does Claude for Manufacturing find out our scrap costing basis, and is it locked down like the labor rate?**

With Infor M3 you will be asked, because M3 does not give standard cost to this plugin. The `onboarding` skill keeps scrap costing basis outside the sensitive commercial rates: it is internal-only, but not confidential in the same way, since it already sits in the ERP. Where the NetSuite connector is live, Claude is told to read it directly from there. "Standard cost from NetSuite" is a method, not a rate, and the connector is the source of truth for which method the plant uses. With M3, or wherever NetSuite isn't connected, it is asked as a plain, non-sensitive config value, and Claude records which source supplied it.